**List Plugin Versions and Get Plugin Version (Claude API)**

List Plugin Versions and Get Plugin Version are the two Claude API endpoints for reading a Plugin's version records. The first returns a Plugin's versions, newest first. The second returns a single version, which can be either a version identified by its ID or the newest version that the Plugin has.

```
GET /v1/organizations/plugins/{plugin_id}/versions
GET /v1/organizations/plugins/{plugin_id}/versions/{version}
```